Deprecated and retired are different states: a deprecated model still functions but isn't recommended, while requests to a retired one fail. After November 30, 2026, one model was in both states at once, depending on the platform. It was retired on Anthropic-operated platforms, following a deprecation on September 30, 2026, and was still offered as deprecated on the partner-operated Amazon Bedrock (`bedrock-runtime`). That model is Claude Sonnet 4.5, and its retirement covered `claude-sonnet-4-5` as well as `claude-sonnet-4-5-20250929`.